# Troubleshooting: a Claude Managed Agents custom tool loop ends early (TypeScript)

**Symptom.** A TypeScript client streaming a Claude Managed Agents session stops reading before the agent's turn is finished. The client answers custom tools, which the session announces with `agent.custom_tool_use` events and the client runs.

**Look at what the session recorded.** Events can be polled as well as streamed. With `@anthropic-ai/sdk`, the beta `list` method returns them in `events.data`, each with a `type` and an `id`:

```typescript
const events = await client.beta.sessions.events.list(session.id);
for (const event of events.data) {
  console.log(`${event.type}: ${event.id}`);
}
```

**Cause 1: exiting on every idle event.** `session.status_idle` does not always mark the end. When `event.stop_reason.type` is `"requires_action"`, the session is waiting for the client and the loop has to keep streaming. Exit only for other stop reasons. With the loop declared as `loop: for await (const event of stream)`, the case reads:

```typescript
case "session.status_idle":
  if (event.stop_reason.type !== "requires_action") break loop;
  break;
```

**Cause 2: the stream dropped or the process restarted.** A stream can fail, or end with no error while the turn is still going. The basic loop, which opens one stream and awaits each call inline, recovers from neither a dropped stream nor a restart.

**Cause 3: a tool threw or a send failed.** Either one stops the basic loop.

For causes 2 and 3, move to Anthropic's reference custom tool loop, which needs `@anthropic-ai/sdk` 1.19.0 or later. It keeps each call's state from the session's own events, so it can reconnect or restart, and it retries failed sends.